A refused Claude API response may omit the interrupted block from `content` and offer a token that lets the app resume on a different model. When that token is returned, it takes the place of the fallback credit token, which a hand-written retry redeems so that a second cache write isn't charged. This behavior after a safety classifier declines a request applies when Resumable Messages is turned on.